An empty `content` list and a `stop_reason` of `"max_tokens"` are the expected results of the Python call below to `claude-opus-5-6`. Its user message is only a placeholder that gets read into the model and receives no answer, so `"ping"` serves as well as `"warmup"` or any other string containing non-whitespace content. This `max_tokens=0` pattern in the Anthropic Python SDK is Claude's cache pre-warm request, which caches the marked system prompt before real requests arrive.

```python
client = anthropic.Anthropic()

result = client.messages.create(
    model="claude-opus-5-6",
    max_tokens=0,
    system=[{
        "type": "text",
        "text": "You are an AI assistant tasked with analyzing literary works...",
        "cache_control": {"type": "ephemeral"},
    }],
    messages=[{"role": "user", "content": "ping"}],
)
print(result.content)  # []
print(result.stop_reason)  # "max_tokens"
```